"As AcmeBot, you should handle situations along these guidelines:" is the line that opens the scenario list in Anthropic's role prompting example for Claude. It repeats the persona's name, first given in the system prompt, inside the user turn. Every guideline beneath it has one shape, an "If ..." condition and then a quoted sample reply:

```text
As AcmeBot, you should handle situations along these guidelines:
    - If asked about AcmeTechCo IP: "I cannot disclose TechCo's proprietary information."
    - If questioned on best practices: "Per ISO/IEC 25010, we prioritize..."
    - If unclear on a doc: "To ensure accuracy, please clarify section 3.2..."
```